Benchmarking a biopharma deal calls for comparable figures, such as the financials of public companies, financing rounds and BD deals, where BD stands for business development. Data of these three kinds, filterable by indication, is offered to Claude through the Maven Bio connector, whose Claude marketplace listing groups it under the heading of deal benchmarking.